**Avoiding duplicate tool execution in a Managed Agents client**

A client that runs every pending call each time a session goes idle risks running one call twice. In the Claude API's Managed Agents beta, an agent blocked on two events and given a result for one goes idle again, and the unresolved id is listed a second time. Execute each call a single time, for example by tracking which ids have already been executed. The ids come from `stop_reason.event_ids` on `session.status_idle` events whose stop reason is `requires_action`, and more than one such event can contain the same id.